**Does switching interfaces give a different key check?**

Moving from the Claude Console to the Admin API after a failed check on a customer-managed encryption key (CMEK) doesn't put the key through a different test. A single check sits behind three entry points: the validate call in the Admin API, the **Add** button on claude.ai, and the **Verify** button in the Claude Console. The provider-specific causes of failure therefore apply to all three. In the Console, the label shown for a failed check is **Connection failed**.